**Surely Managed Agents async tools have left beta on the first-party Claude API by now, so I can drop the beta header there?**

No, keep it. Async tools in Claude Managed Agents, the feature that lets an agent keep working and answering your messages while its tool calls run, have Beta status on every platform that offers them: the Claude API, Claude Models on Google Cloud (Anthropic managed), and Claude Platform on AWS. Requests therefore need the beta header `managed-agents-2026-04-01` on all three.

Sending the header and turning the feature on are separate steps. You enable async tools for one session when you create it, by setting `async_tools` to this value:

```json
{"type": "enabled"}
```

The session also needs a model that your platform lists for the feature.